A site reliability engineer at a podcast hosting service wants a stale entry removed from the **Certificates** list of the company's Claude Enterprise MCP tunnel. The tunnel stack runs in two clusters, and she isn't sure whom to ask or what to check first.

The request to revoke a certificate authority (CA) goes to an Owner or Primary Owner. Before she sends it, she prints the CA fingerprint on each install, which here means both clusters. Each fingerprint is 64 hexadecimal characters and identifies the CA under **Certificates** that belongs to that install.

The order matters because requests fail immediately on any install whose CA is revoked, until an Owner adds the CA again or she replaces it. If an install runs a release before 3.0.0, she asks her Anthropic account team for the fingerprint and revokes no certificate until she has it.